Semantic understanding, the grasp of what a text means, favors Claude over traditional machine learning (ML) when the rules for classifying support tickets depend on it. Claude is especially strong at applying underlying rules in cases where a class is specified through conditions instead of through examples. Traditional ML approaches often fall back on simple pattern matching or on bag-of-words models, which represent a text by the words it contains.